**Can I add a note after my tool results while a server tool is still pending?**

*Claude API. The response has my `get_weather` call plus a `server_tool_use` block with no result. I usually append "keep it brief" as text.*

Leave the note out this time. Send only the `tool_result` blocks for your client tools, and keep the `tools` array the same:

```json
{
  "role": "user",
  "content": [
    {
      "type": "tool_result",
      "tool_use_id": "toolu_01A09q90qw90lq917835lq9",
      "content": "15 degrees"
    }
  ]
}
```

For a server tool that Claude called directly, the API runs it on that request, and the next response opens with its result block. Text after the results ends the turn early, and for a directly called server tool the request then fails with a 400 error naming the unresolved tool.